`max_tokens`, written `maxTokens` in the Java and PHP SDKs and `MaxTokens` in C# and Go, has to grow when Messages API code that never used thinking is pointed at Claude Sonnet 5.6. Thinking can't be switched off on that model, and it draws on output tokens, so the old limit needs headroom. Two related changes go with it. The response-handling code must cope with thinking blocks, the content blocks of type `thinking` that can now appear, and effort should begin at `low`.